A change merged with the `skip-changelog` label may wait to ship until some other change adds a changelog entry for the same package. The reason is that a release omits a package when its `.changelog/` directory holds no file. This applies where PRs add entries and `.version-manifest.json` lists several packages: every package keeps a separate `CHANGELOG.md` and `.changelog/`, and a PR supplies an entry for each package it changes. The behavior is documented in the `CLAUDE.md` of anthropic-sdk-rust.